One character separates the two Google Cloud identifiers for Claude Haiku 4.5, so the right choice depends on who manages the offering in use. A hyphen before the date, as in `claude-haiku-4-5-20251001`, belongs to Claude Models on Google Cloud (Anthropic managed). An at sign in that position, as in `claude-haiku-4-5@20251001`, belongs to Claude Models on Google Cloud (Google managed).